# What stays fixed and what grows in a multi-turn Claude agent

An agent on the Claude API can be split into a constant part and a growing part. Anthropic's Python inventory example keeps the constant part in one function, which issues every request of every turn:

```python
def send():
    return client.messages.create(
        model="claude-opus-5-6",
        max_tokens=16000,
        thinking={"type": "adaptive", "display": "summarized"},
        system=SYSTEM,
        tools=[get_record],
        messages=messages,
    )
```

This version omits the example's printing. `SYSTEM` is the system prompt, and `get_record` is a tool that fetches a product or supplier record by ID. Model, token limit, thinking setting, prompt and tools never vary. The shared `messages` list is the only argument that differs from call to call.

The list grows in three ways. A question adds a user message. Each response adds `{"role": "assistant", "content": response.content}`, thinking blocks included, after which the loop exits when `response.stop_reason != "tool_use"`. When tools were requested, a single user message follows, holding one `{"type": "tool_result", "tool_use_id": block.id, "content": ...}` block per `tool_use` block.

A follow-up therefore needs no new configuration, only `messages.append({"role": "user", "content": question})` on the existing list and another run of the loop. Earlier thinking and tool results are already there for Claude to use.

The example's illustrative transcript shows the benefit. The first question, about product MUG-7, led to lookups of MUG-7 and its supplier, SUP-2. Asked "How about MUG-9? Can both share one order?", `claude-opus-5-6` calls `get_record` once, for MUG-9. It pairs that result (300 units, 30 sold weekly, supplier SUP-2) with the supplier record fetched in the earlier turn and answers that the two products can share an order.